**Config review: write approvals for Claude Desktop's local GitHub connector**

An admin submitted this `managedMcpServers` entry for Claude Desktop on third-party inference, where the built-in GitHub server runs on each device:

```json
{
  "name": "GitHub",
  "server": "github",
  "clientId": "OAUTH_APP_CLIENT_ID_FROM_STEP_1",
  "toolsets": "context,repos,issues,pull_requests"
}
```

The admin also proposed three rules for the entry's `toolPolicy`:

| Tool or pattern | Proposed state |
| - | - |
| `"issue_*"` | `allow` |
| `"*"` | `allow` |
| `merge_pull_request` | `allow` |

**Layers.** Three fields limit Claude, from broadest to most specific. `readOnly` removes every write tool so Claude never sees one, `toolsets` chooses which github-mcp-server tool groups are registered, and `toolPolicy` locks the approval state of each tool. This entry leaves `readOnly` unset, so write tools exist and the policy matters.

**Baseline.** With no policy, Claude asks before each write-tool call outside Auto mode, and the prompt can offer approval for the rest of the task.

**`"issue_*"`.** An `allow` on a narrower wildcard like this one covers no write tool. On its own, it leaves Claude asking.

**`"*"`.** This rule skips seven irreversible tools: `merge_pull_request`, `push_files`, `create_or_update_file`, `delete_file`, `actions_run_trigger`, `pull_request_review_write`, and `delete_repository`. A user can still approve one of them for the rest of a task unless the tool is set to `ask`.

**`merge_pull_request`.** In Claude Desktop 19.28495.1 or later, an `allow` that names one of the seven exactly takes effect, under the same rules as for the Microsoft 365 send tools. On devices with an older version, the rule becomes active when the device updates. If Claude should ask before every merge, change this row to `ask` before devices update.